A cleaned CSV file that Claude saved through server-side code execution can be missing after a hand-written Claude API loop resumes a paused turn (one that ended with `stop_reason: "pause_turn"`). The cause is a resume request that named no sandbox, so the API ran the rest of the turn in a new container, without anything written earlier. The remedy covers more than the resume itself: after the first response that has a `container`, every following request sends the latest `container.id` in the `container` parameter.